**`external_key_id` on `workspaces.update()` (Claude Admin API, Python)**

`external_key_id` is the argument that attaches a customer-managed encryption key (CMEK) to a workspace. It is the last of three steps: `external_keys.create()` registers the key, `external_keys.validate()` validates it, and `workspaces.update()` attaches it.

```python
key = client.beta.organization.external_keys.create(
    display_name="prod-key", geo="us",
    provider_config={"type": "aws", "kms_arn": "arn:aws:kms:..."},
)
client.beta.organization.external_keys.validate(key.id)
client.beta.organization.workspaces.update("wrkspc_...", external_key_id=key.id)
```

Claude Platform on AWS is an exception: it uses a different client and has no validate step. The methods shown are in SDK releases from August 26, 2026 on.